The RCP exception for Enterprise Frontier Safeguards (EFS, in beta) customer-owned storage lets Anthropic's AWS account past a resource control policy that denies AWS STS actions to outside principals. The edit often falls to a different team, the one that manages your AWS organization's policies, so put the request in early. To confirm that it took effect, run **Test setup** in the Claude Console. As long as a policy blocks Anthropic, the test fails at the IAM roles and lists several failed checks.